On Microsoft Foundry, the Messages API includes vision, Claude's support for images as input. Its status is Available, its availability is stable, and it extends to all models. The Foundry listing has no footnote on image sources or sizes, unlike the listings for Amazon Bedrock and Claude Models on Google Cloud (Google managed), which limit images to base64 sources.